Extended thinking (`thinking.type: "enabled"` with `budget_tokens`) makes a supporting model, such as Claude Haiku 4.5 or Claude Opus 4.5, think at the start of each assistant turn. The difficulty of the request makes no difference to whether thinking happens. In other respects this deprecated Claude API mode follows the general rules: thinking blocks, summaries, signatures, and billing all work as they do for any thinking.